An independent record label is filling in mood and genre descriptions for its back catalog. A script calls the Claude API overnight, the results land in a database, and staff look at them whenever they get around to it. The developer wonders whether streaming or paying for faster output would help.

Neither fits, because nobody is waiting. Such a workload belongs with Batch Processing and with cost optimization, the `cost-optimize` workflow, and not with latency optimization. Streaming shortens the wait people feel, and no one watches these responses arrive. Fast mode costs more for speed that nobody here would notice.

The label's fan-facing chat is a different kind of traffic and is profiled, ranked and reported separately, since one blended number misleads. A catalog job with a deadline would also differ: it could run independent tasks concurrently, bounded by rate limits.